Session rules at a car rental company are set in one identity provider, and the IT lead assumes they cover every admin tool. A developer points out a gap: the people who can reconfigure Claude's private connection to the fleet-status tools sign in to Anthropic's web console separately.

The fix for teams using MCP tunnels on Claude Platform, a research preview feature that connects Claude to MCP (Model Context Protocol) servers, is to enable SSO (single sign-on) for the organization. Tunnels, federation rules and service accounts are all managed in the Claude Console, so the admins there can change any of the three. Once SSO is on, the identity provider's session controls are enforced on those admins. The rental company's existing session rules then apply to the people who manage its tunnel.